Lena is a developer building a question-answering tool for a museum's volunteers. Her current defence against made-up answers is a line in the prompt begging the model not to invent anything, and she suspects better tools exist.

Claude Academy's AI Capabilities and Limitations course names four kinds of product feature that address this problem: citations, uncertainty signaling, constrained generation and generator-verifier loops (also called the generator-verifier pattern). They exist specifically because of Next Token Prediction, the mechanism by which generative AI writes word by word from what tends to follow what, and which can yield text that sounds true without being true. These features are mitigations: they push the limitation further out. Lena can look for them when choosing how to build her tool, and her volunteers should still verify precise claims such as dates, names and quotes.